An architecture firm's chat assistant renders floor plans in the background and has two safety nets for refused requests: a backup model named in the request, and retry code in the app that switches to another model. The developer wonders whether either backup can be any model at all.

Neither can, once async tools are in play on the Claude Messages API. The rule covers every request that holds the wait tool, a running result (the call is still going), or a late result (sent afterwards for an earlier call). Each model listed in `fallbacks` must support async tools, and a listed model without that support makes the request return a 400 error. The model that the app's own retry code falls back to on the client side needs async tool support as well, so the developer checks both backups before shipping.